**Handing a multi-step job to Claude**

Some work consists of several steps that add up to one result, such as collecting background from email, Slack and earlier meeting notes ahead of an important call. A person who wants to hand that entire job to Claude can do so in Claude Cowork. Delegating complete work that spans multiple steps is what Claude Cowork makes possible, whether the person contributes during the task or has it run at a scheduled time.